Four admins at a consulting firm each save reusable starting points for analyses of Claude usage. Ingrid writes the monthly admin newsletter and currently asks around to find out whether any new ones were added.

A filtered call to the Compliance API replaces the asking. The reusable starting points are Smart Reports templates, which reports can be started from, and a Smart Report is an aggregate analysis of the organization's usage over a date range. When an organization admin saves a new template, the activity feed records `claude_insights_report_template_created`. The activity identifies the template with a required `template_id`, such as "itpl_01HX...".

```
GET /v1/compliance/activities?activity_types[]=claude_insights_report_template_created
```

Ingrid reads `template_id` from each item, and the `actor` field shows who performed the action. The optional `created_at` helps her pick out the month's entries. Edits to an existing template are logged under a different type, `claude_insights_report_template_updated`.